**I figured `workflow_run.error` always means one of my existing runs broke. A teammate says it can fire with no run at all?**

Your teammate is right. In Claude Managed Agents (beta), `workflow_run.error` covers two situations for dynamic workflows: an error in a run, and a start that the server refused. When no run was created, the event's `workflow_run_id` is `null`.

The `error` object has a `type` and a `message`, the same fields as `result.error` on `workflow_run.status_ended`. Check the id before using it as a key. In Python, with the payload as a dict:

```python
def on_workflow_error(event):
    error = event["error"]
    run_id = event["workflow_run_id"]
    if run_id is None:
        print("no run created:", error["type"], error["message"])
    else:
        print(run_id, error["type"], error["message"])
```